Checking whether an AI's answer is accurate, appropriate, coherent and relevant means evaluating the output itself. That activity differs from examining how the AI reached the answer or how it conducted itself in the conversation. The AI Fluency framework, presented in Claude Academy's AI Fluency Framework Foundations course, gives this evaluation of output quality the name Product Discernment.